An operations lead at a logistics firm is deciding how to set up an AI integration. One option has staff work back and forth with the model on each job, and the other passes whole jobs to it. She wants to know which way businesses tend to go.

Anthropic's 2025 Economic Index, which analyzed over 3.5 million anonymized Claude conversations, found that 77% of business API usage showed automation patterns. Automation here means a company hands off a complete task to AI instead of using it as a collaborative assistant. Consumer usage showed the same pattern only around 50% of the time. Businesses on the API therefore leaned toward full handoff far more than consumers did, and the handoff design she is weighing matches the more common business pattern.